The Cardboard plugin, an AI video editor in the Claude marketplace, includes a group of tools named for projects, timelines and jobs. The project tools are `create_project`, `list_projects` and `project_status`. The timeline tools are `apply_timeline`, `check_timeline` and `print_timeline`. The job tools are `job_status` and `cancel_job`. Cardboard's tool list also has `export_video`, `account_usage` and `docs`.